An engineer maintaining a credit union's member portal pasted the styles for a "Continue with Claude" sign-in button into the page and got a bare link with no border. The portal's Content Security Policy, the set of rules that tells the browser what the page may load, doesn't allow inline styles.

The button belongs to Claude Platform OAuth, which is in beta. Anthropic supplies its CSS as a `<style>` block, whose normal home is the page's `<head>`. When the policy forbids inline styles, the block's rules go into the site's own style sheet instead. These two rules, excerpted from the full set, show the form they take once moved:

```css
.claude-button:hover {
  background: var(--claude-button-fill-hover);
}
.claude-button path {
  fill: #D97757;
  stroke: none;
}
```

He copies every rule from the block into the portal's style sheet and removes the `<style>` block from the page.